**Q: Gusto plugin for Claude: which tools cover pay runs and hours?**

Four tools in the Gusto plugin's Claude marketplace listing relate to payroll and time tracking. For payroll there are `list_payrolls` and `run_payroll`. For time there are `record_time` and `list_time_records`. Each pair has one tool whose name begins with `list_` and one named for an action. A condition applies to running payroll: the listing says that eligible customers can run payroll in Claude, so that ability isn't open to every Gusto customer. All four belong to the plugin that connects Claude to a Gusto account.